**Briefing: Affiliate Promotion with AfterShip Channels for TikTok Shop**

**Purpose.** The AfterShip Channels for TikTok Shop plugin for Claude supports affiliate promotion, in which creators and influencers act as partners who promote a seller's products. Its Claude marketplace listing describes three tasks that sellers can carry out within their AI workflow: discovering relevant creators and influencers, finding the right partners for their products and video content, and preparing creator outreach.

**Affiliate and plan tools.** Three tools form the affiliate group: `enable-affiliate-store`, `get-affiliate-skill` and `get-affiliate-listings`. A fourth name that carries the word "affiliate", `check-affiliate-plan`, sits among the status and plan tools. The other two in that group are `check-billing-plan` and `check-onboarding-status`.

**Creator tools.** Five tools deal with creators:
1. `search-creators`
2. `resolve-creators`
3. `get-creator`
4. `get-creator-lists`
5. `get-creator-list`

**Samples and outreach.** Each of these subjects has two tools, one with a plural name and one with a singular name. For samples, the plugin offers `get-samples` and `get-sample`. The outreach pair is `get-outreaches` and `get-outreach`.

**Claimed benefit.** The marketplace listing claims that the plugin reduces manual work and switching between tools, so that sellers get more done. It makes this claim about a seller's work across selling channels as a whole.